**`anthropic-version` header on List Service Accounts**

`anthropic-version` is an optional string header accepted by the Claude API's List Service Accounts endpoint, `GET /v1/organizations/service_accounts`. Anthropic's example request for this endpoint sends the value `2026-10-21`. The header is separate from authentication, which requires an OAuth access token with the `org:admin` scope; Admin API keys are not accepted.

```bash
-H 'anthropic-version: 2026-10-21'
```